**Q: What is IP Author? I saw it in the Claude marketplace.**

IP Author is a plugin for patent search and analysis, listed in the Claude marketplace under the description "Patent search and analysis." After adding it to Claude, a user can search and analyze two bodies of data: IP Author's global patent corpus, which the listing puts at 183 million publications, and US prosecution data. The geographic scope of the two differs, since the publication corpus is described as global and the prosecution data as US. According to the listing, what the plugin returns is research support rather than a legal opinion, and qualified counsel should review it.